**How `COMPACT_PROMPT` protects user instructions**

`COMPACT_PROMPT`, Anthropic's May 13, 2026 example prompt for summarizing a Claude computer use agent's history, orders the model to keep all user instructions verbatim. That covers every "DO NOT", "ALWAYS" and "MUST" instruction, plus any corrections that changed the approach. The prompt gives its reason and sets three analysis steps to complete before the summary is written:

```
CRITICAL: Preserve ALL user instructions verbatim. User instructions are the most
critical element. If they are lost, the agent will deviate from the task.
```

```
1. Extract every user instruction, requirement, and constraint
2. Identify if this is a repeatable workflow (e.g., processing N items)
3. Chronologically trace what actions were taken and what happened
```